**My Claude Enterprise MCP tunnel client keeps logging `relay authenticated` over and over. I tailed recent logs with `--since` and saw nothing about a limit, so it can't be capacity, can it?**

It still can. A tunnel client that is refused because the tunnel is at its limit waits and repeats `relay authenticated`. The line that confirms it, `relay reports this tunnel at capacity`, is only written during roughly the first minute of that wait, so a `--since` filter can hide it. Read the tunnel client's log again with no `--since` and search for that line.

On Helm, check which pod wrote it. If the line is an older one and the pod shows `2/2` under `READY`, you don't have to do anything about it.